A business school student modeling a cash acquisition funds half from the buyer's bank balance and half with a loan. His earnings result looks too good, and he is also unsure which company's tax rate to apply to his adjustments.

The notes in the merger-model skill, part of the investment-banking plugin in Anthropic's anthropics/financial-services repository, cover both problems. The skill warns: "Don't forget foregone interest income on cash used and new interest expense on debt raised". Foregone interest is what the cash would have earned had it not been spent, and new interest expense is the cost of the borrowing. Each has its own after-tax line in the skill's pro forma earnings-per-share table.

On tax, the skill says the rate on synergies and interest adjustments should match the acquirer's marginal rate. The student should therefore apply the buyer's marginal rate to synergies and to both interest lines.